**I wear one of these conversation-capturing devices all day and I'm curious about the Areta plugin for Claude, but I'm honestly not sure what I'd ask it to help with. Any suggested uses?**

The Areta listing in the Claude marketplace offers three ideas. One is reflecting on your week, using the memories Areta has made from conversations your wearable captured. Another is recovering commitments that came up in those conversations. The third is developing a project from the goals and constraints you have already discussed, which means the planning starts from what was said earlier. All three rest on the same premise in the listing: past conversations become memories you can come back to and build on with Claude.